A web developer is trying Claude on a long practice registration page. One field sits far below the visible area, and he also wants to run a snippet of script inside the page.

The browser tool in `browser-use-demo`, the Browser Automation Demo in Anthropic's claude-quickstarts repository, has an action for each need. `scroll_to` scrolls an element into view and requires `ref`, the identifier that the demo's JavaScript utilities generate for a page element. `form_input` sets a form element's value directly and requires both `ref` and `value`. `execute_js` runs JavaScript code in the page context and requires `text` containing the JS code. The refs appear in the output of `read_page`, which returns the DOM tree. He uses made-up entries, since the demo's README warns against entering personal credentials or sensitive information.